**Keeping the location consistent across video segments**

When a video is built from several separately prompted segments, the location has to carry over across the cuts. The QuickDesign skill covers this with a fixed phrase that closes every segment's prompt:

```
"in the same exact setting throughout — <scene tokens>"
```

Specific terms for the scene go where `<scene tokens>` stands. The skill's narrative-arc reference, a file in the GitHub repository anthropics/claude-plugins-community, calls this closing phrase the setting pin and assigns it the job of location continuity.